A run marked `session_creation_rejected_error` on a Claude Managed Agents (beta) scheduled deployment is one that could not have async tools, the feature that `async_tools: {type: "enabled"}` requests for each run's session. This failure does not pause the deployment, so its cron schedule stays active. If runs keep failing with this error, update the deployment with the following field.

```json
{"async_tools": {"type": "disabled"}}
```